**Q: For a facility cath case, I assume Anthropic's procedure-coding skill only needs the implant log to find device codes. Correct?**

Not quite. The procedure-coding skill in anthropics/healthcare tells Claude to read both the procedure narrative and the supply or implant log, because operative prose often names devices only in passing ("wire advanced," "sheath placed," "device deployed") rather than in a discrete list. This applies to any catheterization, endoscopy, interventional or implant procedure in a facility. According to the skill, each single-use device the procedure consumed codes separately as a HCPCS Level II C-code under hospital outpatient rules. The devices it names are guide wires, introducers or sheaths, diagnostic or guiding catheters, leads, stents, closure or embolization devices, and balloons.